**One of our engineers is leaving Friday, and I just found a nightly job running on her personal Claude API key. Will it keep going after we take her out of the org?**

It won't. A personal API key stops working when its user is removed from the Claude organization, so the nightly job loses its credential once she is removed.

Move the job to a different key before Friday. A service account key is one option: it acts as a service account, a non-human identity, and it continues to work even when the person who created it leaves. Workspace API keys also survive user removal. Whichever you pick, create the new key in the Claude Console, because the Admin API can't create API keys.